**Q: Once Mitratech Legal is connected, does Claude get to see everything our department has in TeamConnect?**

Only if your own account can see it. With the Mitratech Legal plugin, you sign in using your own Mitratech TeamConnect account, and the plugin's Claude marketplace listing says that Claude therefore sees and changes only what your TeamConnect permissions allow. The limit applies to reading and to editing alike. If your permissions don't let you view a certain matter, Claude working under your sign-in can't view it either, and if you aren't allowed to change a record, Claude can't change it on your behalf.